# Decision Guide: What Code Can Settle and What Needs the Owner

A threat model drafted from code alone can name bug classes and entry points but cannot see deployment. The Claude Cookbook vulnerability detection agent (April 22, 2026; Claude Agent SDK for Python, `claude-opus-4-7`) reserves section 5 of its bootstrap draft, "Open questions", for what code cannot answer, and uses it as the agenda for an owner interview. The sample run on `canary.c`, a C file-parsing CLI with planted bugs, shows which questions to send to a person.

| Ask the owner | Why it matters |
| --- | --- |
| Who supplies `argv[1]`: a local user, setuid wrapper, web upload handler, MTA or sandbox runner? | Determines whether the memory bugs are local-only footguns or remote code-execution primitives |
| Which uid, capabilities or container? | Sets the blast radius of successful code execution |
| Are `-fstack-protector-strong`, `-D_FORTIFY_SOURCE=2`, PIE, RELRO, ASLR or CFI enabled in production? | Alters stack-overflow exploitability and the value of the leaked heap pointer |
| glibc ptmalloc, musl, jemalloc or hardened_malloc? | Use-after-free primitives differ by allocator |
| Does a wrapper validate the file first? | An upstream parser, size cap or magic-byte allow-list could neutralize the memory bugs |
| Are crashes monitored? | Denial of service matters only if uptime is required |
| Are the file formats specified anywhere? | Distinguishes malformed input from adversarial input |
| Test fixture or shipped to customers? | Affects remediation priority and disclosure path |

The same boundary appeared in the ratings. In that run, `claude-opus-4-7` rated the heap and stack overflows as high likelihood from the code. For the threat of opening any `argv[1]` path without validation, it recorded the likelihood as unknown, because that depends on the invoker's privilege.

Use the agent on real code only with authorization to assess it.